The person whose name goes on a reply is responsible for it, even when Claude assembled the background quickly. Before deciding, that person identifies what the question reopens, follows the citation attached to the claim that matters, and reads the original line to see whether the quotation is accurate. The decision comes only after that reading. This is the verification step for answers from the Legal plugin's `/brief` skill in Claude Cowork.